`created_by_actor_id`, `updated_by_actor_id` and `archived_by_actor_id` are read-only String attributes of the `anthropic_service_account` data source in the Anthropic Terraform provider. Each holds the tagged ID, marked `user_` or `svac_`, of an actor that acted on the service account, a named non-human identity within the caller's organization. The first identifies the actor that created the account, the second the actor that last updated it, and the third the actor that archived it. One schema entry reads:

```
- `created_by_actor_id` (String) Tagged ID (`user_`/`svac_`) of the actor that created this service account.
```